**`"jwks": { "type": "discovery" }` on an Entra federation issuer**

Discovery mode, written as `"jwks": { "type": "discovery" }`, is the setting to use on an Anthropic federation issuer that represents a Microsoft Entra tenant. It fits because Entra publishes an OIDC discovery document at the tenant-specific issuer URL. Every Entra tenant federated with the Claude API gets a separate issuer record. This one serves Azure Kubernetes Service (AKS) pods presenting v2.0 tokens:

```json
{
  "name": "azure-prod-tenant",
  "issuer_url": "https://login.microsoftonline.com/<TENANT_ID>/v2.0",
  "jwks": { "type": "discovery" },
  "max_jwt_lifetime_seconds": 7500
}
```